**Q: Our firm is registered as both an investment adviser and a broker-dealer. I take it the Reg BI part of the Claude for Financial Advisors checklist applies to us?**

A: Yes, for the firm's broker-dealer activity. The SEC compliance checklist in Anthropic's Claude for Financial Advisors plugin, a snapshot of the rules as of July 2026, calls such a firm a dual registrant and includes it in the broker-dealer rules. Reg BI, as the checklist describes it, governs recommendations made to retail customers in a broker-dealer capacity. Four obligations are listed: Disclosure, Care, Conflict of Interest and Compliance. The same checklist item also checks that Form CRS was delivered.